**Git identity in `tres-request-skill-update`**

`tres-request-skill-update`, the TRES Finance plugin's feedback skill for Claude Code, collects the submitter's git identity for the feedback record with this command:

```bash
git config user.name && git config user.email
```

Line 1 of the output becomes `agent_name` and line 2 becomes `agent_email`. When git is not available, the skill uses the system username instead and leaves the email empty.